Established development processes should not have to change when a team brings in AI coding assistance. Version control, test frameworks, build tooling and deployment pipelines are all expected to work naturally alongside an agentic coding solution, which has to fit the workflows and toolchains already in place. That requirement appears in Anthropic's Code Modernization Playbook, among the capabilities to assess when selecting a tool for code modernization.